**Q: Added Stripe to Claude Tag. How do I confirm it works?**

A: Ask Claude what it can reach. Go to a channel where the Stripe connector is on, start a new thread, and send:

```text
@Claude what can you access from this channel?
```

Once the connector is live, Stripe appears in the list that Claude returns. Both conditions are part of the check: the channel needs to be one where the connector is on, and the thread should be new. New threads pick up the connector on their own, whereas in an existing thread you ask Claude to use Stripe by name.